**On Windows, Claude Code in VS Code used to report exit code 4294967295 right after finishing a reply. Was I losing my conversation?**

No, nothing was lost. The native Claude Code build on Windows can exit with code `4294967295` right after a turn completes. Before v2.1.273, the VS Code extension showed the `Claude Code process exited with code N` error for that exit at every turn boundary.

From v2.1.273, the extension closes the session quietly instead of showing the error, provided the exit lands at a turn boundary with no message waiting and no background task running. Your next message resumes the conversation.